Now and then a birdwatching society's record checker dies near the end of a long job, just as it returns the result of a slow weather-history lookup. In Claude Managed Agents (beta), the server can refuse a `user.custom_tool_result` with a 400 when it arrives after the call's thread (the context-isolated event stream of the agent that asked) has been archived. A loop following dynamic workflow runs logs that refusal and carries on. In TypeScript:

```typescript
try {
  await client.beta.sessions.events.send(session.id, {
    events: [{
      type: "user.custom_tool_result",
      custom_tool_use_id: event.id,
      content: [{ type: "text", text: result }],
    }],
  });
} catch (error) {
  if (!(error instanceof Anthropic.BadRequestError)) throw error;
  console.log(`Answer to ${event.name} refused: ${error.message}`);
}
```

The `instanceof` test rethrows every other kind of error, so unrelated failures still surface. Python reaches the same result with `except anthropic.BadRequestError as error`, printing `error.message`; other exception types propagate.